Designing a table for Claude Academy course records from the Admin API (Claude Enterprise only, not with HIPAA readiness enabled)? The member comes from `actor`, which has `user_id` and `email_address` when its type is `user_actor`. The course is given by `course_id` and `course_title`, progress by the `status` object, and times by `created_at`, `updated_at` and `badge_issued_at`. These records, called enrollments, arrive in the response's `data` array alongside `next_page`. When no enrollments count toward your organization, `data` has nothing in it.